**What access the per-user token report needs**

A Claude Enterprise plan and an API key scoped to `read:analytics` are the prerequisites for reading the legacy per-user token report in the Claude API. With the key stored in the environment variable `ANTHROPIC_API_KEY`, Anthropic's curl example presents it in the `Authorization` header, after the word `Bearer`:

```bash
curl -G https://api.anthropic.com/v1/organizations/analytics/user_usage_report \
    -H 'anthropic-version: 2026-10-21' \
    -H "Authorization: Bearer $ANTHROPIC_API_KEY" \
    -d 'starting_at=2026-09-01T00:00:00Z'
```

The endpoint reached this way is Get Per-User Token Usage, whose replacement for new work is `GET /v1/organizations/analytics/usage`.